**What the Compliance API records about Claude artifacts**

The Compliance API records artifacts made in conversations and in the Artifacts tab at the artifact level. For docs, it captures events for the doc itself, but activity inside the doc, such as edits and comments, isn't recorded yet. For Claude Data artifacts (made from the Data template), it records creation, viewing, editing, and deletion, and leaves out their content.